A closed laptop does not halt a Claude Cowork task, because Claude continues the work in the cloud. A person can begin the job on a phone and then, from any location, look in on progress, change its direction or go over the result. Availability depends on the plan: it is opt-in for Enterprise, while Anthropic provides it automatically on Pro, Max, Ultra and Team.